**Executor and advisor: the two `model` fields**

In a Claude API request that uses the advisor tool (beta, header `anthropic-beta: advisor-tool-2026-03-01`), the word `model` appears twice. The top-level `model` names the executor, which does most of the token generation. The `model` inside the tool definition names the advisor, which is consulted for planning. The advisor must be at least as capable as the executor, so only specific pairs are valid, and any other pair returns `400 invalid_request_error`. This request fragment shows a valid pair:

```json
{
  "model": "claude-haiku-4-5",
  "tools": [
    {"type": "advisor_20260301", "name": "advisor", "model": "claude-opus-4-8"}
  ]
}
```